Siddharth maintains the backend of a veterinary appointment app and wants a script that lists everyone in his company's Claude Console organization. He holds the `developer` role and manages API keys regularly, yet he can't create the key that the script needs.

The script belongs on the Admin API, which manages members, workspaces, invites, and API keys programmatically. His role is the obstacle: `developer` covers the playground and API keys, while only `admin` adds managing users. In a Claude Console organization, creating a Console Admin API key (it starts with `sk-ant-admin...`) requires the admin organization role, and so does signing in with the `org:admin` scope to obtain an access token.

An admin therefore has to provision the key, or Siddharth has to become an admin. The key goes in the `x-api-key` or `authorization: Bearer` header. The access token goes in `authorization: Bearer`.